Before scoring the scripts that Claude writes for a museum's audio guide, a contract developer wants to know what to settle with the curators. His notes so far say only "check quality."

Building an eval for a Claude app (example inputs, a runner and a grading method) involves several key decisions. These include the grader type, where the inputs come from, what "good" means, and which guardrails matter. For the museum, the inputs might be existing exhibit descriptions, "good" might mean accurate and easy to follow by ear, and a guardrail might be a limit on script length.

The `/claude-api build-eval` command in the claude-api skill raises such decisions through the `AskUserQuestion` tool, with two to four concrete options each. Its own pick comes first, labelled "(Recommended)", so he can accept defaults quickly and override only where the curators disagree.